**Setting up a TypeScript service, and my lead just said "use Claude Platform on AWS." I've no idea what to import. Can someone show the first lines?**

Claude Platform on AWS, Anthropic's own service reached through AWS infrastructure, has a dedicated TypeScript package named `@anthropic-ai/aws-sdk`. Install it from npm:

```bash
npm install @anthropic-ai/aws-sdk
```

Then import the default export and construct the client:

```typescript
import AnthropicAws from "@anthropic-ai/aws-sdk";

const client = new AnthropicAws();
```

Watch the capitalization: the TypeScript name is `AnthropicAws`, while Python spells its class `AnthropicAWS`. The client needs an AWS region and a Claude workspace ID, with no default for either, so set `AWS_REGION` and `ANTHROPIC_AWS_WORKSPACE_ID` or pass the values as constructor arguments. From there you use it like the first-party client, with bare model IDs such as `claude-opus-5-6`.